Guessing from a Python example, a .NET developer at an architecture firm types `new AnthropicGoogleCloud()` into the bid-proposal drafting tool. The firm reaches Claude through its Google Cloud project on the Anthropic-operated service, so the platform is right, but the class name belongs to another language.

In C#, the client for Claude Models on Google Cloud (Anthropic managed) is `AnthropicGoogleCloudClient`, with `Client` at the end. The shorter name is the one Python and TypeScript use. The C# class comes from the package `Anthropic.GoogleCloud`, and the namespace to import has the same name.

```bash
dotnet add package Anthropic.GoogleCloud
```

```csharp
using Anthropic.GoogleCloud;

var client = new AnthropicGoogleCloudClient();
```

To set the project and workspace in code, the developer uses `Project` and `WorkspaceId` on `GoogleCloudClientOptions`; values passed that way win over environment variables. This client is in beta, and the latest package release is the one to use.